A maintainer has confirmed that the permission check in front of her admin handler runs under every setting its guard mentions. She still wonders whether some optional feature opens a side door. The configuration interaction audit in the Claude Security plugin for Claude Code checks for this under the name of the inverse route.

The inverse route means option-gated paths that reach the same protected handlers or resources without traversing the enforcement point at all, the enforcement point being where the check executes. Studying the guard cannot reveal these bypasses, because they never appear in the point's own guard. Claude therefore enumerates the paths that reach the protected resource and checks the audit's list of interaction patterns. One listed pattern is fallback downgrade: a strict option paired with a compat or legacy option whose path skips the strict check.